**I'm writing a runbook for bringing our Google Cloud KMS key to Claude Platform. What's the sequence on the Claude side, and where should a sign-off go?**

Customer-managed encryption keys (CMEK) are set up in three stages in the Claude Console:

1. Add the key under **Encryption keys** on the Data retention page. Enter a **Display name**, select **Google Cloud KMS** if you're asked for a provider, and paste the key's full resource name.
2. Verify the key with the **Verify** button.
3. Attach the key to a workspace.

Put the sign-off before stage 3. Attaching can't be undone, and the key can't later be removed from the workspace or replaced. If your team prefers automation to clicks, the Admin API can script this part on Claude Platform.